A platform engineer at a game studio is building a dashboard that groups failed requests from bulk Claude jobs by cause. He has been adding categories one at a time as he discovers them and would like the complete set.

When a Claude API Message Batch result has `type: "errored"`, the category is in the nested error object at `result.error.error.type`. It takes one of nine values:

- `invalid_request_error`
- `authentication_error`
- `billing_error`
- `permission_error`
- `not_found_error`
- `rate_limit_error`
- `timeout_error`
- `api_error`
- `overloaded_error`

Each value names the broad category of the failure, so nine buckets are enough for his dashboard. The `message` next to the type can be displayed as detail, but its wording can change and should not be used for grouping.